The owner of a small travel agency has been shown several charts about her booking-policy chatbot's search step. Her question is simpler: out of everything customers ask, how often is the final reply right?

End-to-End Accuracy answers it. In the Claude Cookbook's guide to retrieval augmented generation (RAG), where Claude answers using passages fetched from a knowledge base, this metric is the number of correct answers divided by the total number of questions. It evaluates the entire pipeline, from retrieval to answer generation, whereas Precision, Recall, F1 and Mean Reciprocal Rank cover retrieval alone.

Her developer needs test questions with known correct answers. On a 100-question set, 81 correct replies give 81%. The guide's recorded run rose from 71% to 81%, using Claude 3 Haiku for generation and Claude 3.5 Sonnet as judge, so current models will give different values. The full end-to-end evaluation can be skipped to conserve tokens.